**Q: If my agent exists only to deliver a Slack message and the connector is mocked, I gather the first version just hands me the finished message as a file. Do I have that right?**

You do. When delivery is the point of a Claude Managed Agents build, the launch-your-agent skill makes the message itself the v0 deliverable: the exact Slack message, email or ticket text, or a schema-true payload (one matching the real endpoint's schema), saved as an output file you can paste or send by hand. The next version only adds the sending. In the skill's mocking pattern, the agent writes schema-true payloads to an outbox or calls a stubbed custom tool, which makes the real connector a one-step swap in v1.